Whether you send Messages API requests or run Managed Agents sessions, you can trace them regardless of which model you choose. That holds on three platforms: Claude Models on Google Cloud (Anthropic managed), Claude Platform on AWS, and the Claude API. The feature that provides these spans is OpenTelemetry API tracing, which every model supports.